**Q: Who decides that a tool gets called in the Claude API: me or the model? And based on what?**

Claude makes that decision, and it uses two inputs: what the user asked for and the description of the tool. Given a `get_weather` tool described as "Get the current weather for a given location." and a user asking about the weather in San Francisco, Claude can match one to the other.

Deciding and executing are separate steps. What Claude produces is a structured call. For a client tool, your application runs that call. For a server tool, such as web search, Anthropic runs it. The description you write for a tool is therefore part of what determines when Claude uses it.